**Checking important findings by hand**

A report from an automated desktop run still needs a person to read it. When Claude has finished clicking through an application and has documented its findings, go over what it found, and confirm manually any result that is important. This review step is one of the best practices for computer use, the feature that lets Claude interact directly with a desktop environment for QA testing, repetitive workflows and exploring complex applications.